Chloe, a student building a budgeting app, wants to switch back to an older model in Claude Code to compare answers. She opens the model menu after updating and no longer sees the older models listed below the current ones.

They were moved into a group. Claude Code 2.1.319 changed the `/model` picker, the menu for choosing which model a session uses, so that older models are grouped under a "More models" row instead of being listed after the current ones.

To find hers, Chloe types:

```
/model
```

She then goes to the "More models" row, where the older models are grouped, and picks the one she wants from there.